**Q: What did Anthropic actually release for companies that want to build shopping agents on Claude?**

A: Anthropic launched a blueprint for building commerce agents on Claude, meaning AI agents that help customers shop or help merchants run a store. It contains the harnesses, patterns and guardrails that, according to Anthropic, an engineering team needs to get a commerce agent running in days. At launch it came with live demos for each vertical it covers (retail, travel, telecom and ticketing) and an engineering deep-dive on how it was built. Anthropic described the release as arriving just in time for holiday season planning.